**A block to leave untouched in message history**

Code that rebuilds message history between Claude API calls has to preserve, unmodified, the block that reports tool search results. It can be recognized by a `tool_use_id` matching the search call's `srvtoolu_...` ID and by a nested `tool_search_tool_search_result` object. Inside that object, a `tool_references` array names each discovered tool with an entry like this:

```json
{ "type": "tool_reference", "tool_name": "get_weather" }
```

The block's type is `tool_search_tool_result`, and it appears when Claude 4.5 or a later model uses the tool search tool.